**Q: My understanding is that a schema compiles once and is then cached for a day, so one warm-up call each morning covers us. We use Claude Opus 5.6.**

A warm-up call gives no such guarantee on that model. Structured outputs on the Claude API do have a 24-hour cache: a new schema incurs a compilation cost, and later requests with the same schema use the cache. Claude Opus 5.6 and Claude Sonnet 5.6, however, can compile the same JSON output schema again on a later request.

Compiling often can also return a 429 or 529 error. Your client should be ready for those two status codes, and for compilation latency, even when the schema in `output_config.format` has not changed since the morning.